An engineer generating slides in JavaScript can get text into table cells but cannot make one clickable. She needs each row to open a deal page.

In pptxgenjs, the library that the S&P Global plugin's funding-digest skill uses to build its slide, a hyperlink is added to a table cell through the `options.hyperlink` property on the cell object. The skill's Capital IQ deal link cell looks like this:

```javascript
{
  text: "View →",
  options: {
    hyperlink: {
      url: `https://www.capitaliq.spglobal.com/web/client?#offering/capitalOfferingProfile?id=${transactionId}`
    },
    color: "2B5797",
    fontSize: 9,
    fontFace: "Arial"
  }
}
```

The `text` field holds the visible label and `hyperlink.url` holds the destination, with `transactionId` inserted for each deal. The remaining options set the muted blue `2B5797`, a font size of 9 and Arial.